Single-shot requests that end in fresh text each time, for example the current time and a new question appended to a fixed context, need a breakpoint placed by hand in Claude prompt caching: `cache_control` directly on the last static block. Letting the Claude Messages API choose would land the breakpoint on the last cacheable block, which here is the varying one, and no request would hit the cache. That self-placing mode, enabled with one `cache_control` field at the top level of the request, is automatic caching.